# Timeline of data at risk after a restore

After a database restore on a self-hosted Claude Managed Agents server, data needs attention at three separate points.

**When sandboxes start.** Two groups of sessions lose their `/workspace` files: sessions that you archived again after the restore, and sessions that are newer than the backup. Copy their files while only the servers are running.

**When service resumes.** Confirm that a session with an unpaused agent can run a command before you start your applications. If you use the Files API, this command lists the files whose contents are gone, and the documentation in the new release archive shows how to run it:

```bash
cma-server files audit
```

Client writes made after the backup remain in the database whose name ends in `_upgraded`. Keep that database while you need them, and drop it afterward.

**When retention returns to normal.** During the restore, the workspace retention value (`CMA_SANDBOX_WORKSPACE_KEEP` in `.env`, or `dispatcher.retentionDays` in sandbox values files) is set to `0`. Once the usual value is back, sessions that have been idle for longer than the limit lose `/workspace`. Wait until the usual limit has passed since the restore, and on some older releases until you have also upgraded again. Reset the idle time of the sessions that you unpaused before you make the change.

Set each noted value in the files of the release that runs at that time. On Docker Compose, remove the setting from `.env` if you noted none, and expect `docker compose up --build -d` to stop running sandboxes. On Kubernetes, leave `0` where you noted no value, since it is the default, and apply the change with `helm upgrade` for the sandbox chart from the top directory of that release's archive.